After a routine deployment, the on-call engineer for a recipe chatbot sees input spending jump, although nobody remembers editing the prompt. She suspects that requests have stopped reusing their saved prefix, but she cannot tell what changed. Anthropic advises monitoring the prompt cache hit rate carefully and offers two aids. Claude Console provides prompt cache diagnostics, including the reasons for cache misses; it can compare consecutive requests and identify exactly where the prompt prefix diverged. If hits drop unexpectedly, the cache diagnostics API tells developers exactly where two requests diverged. The location matters because reads from Claude's prompt cache, the saved processed state of a prompt, must be byte-exact. A dynamic timestamp in the system prompt or a changed tool definition is enough to cause a miss.